**Supplying an HTTP client and importing a top-level error in Python**

Developers who wanted Anthropic's Python library to use an httpx client of their own got that option on 2023-10-11. Those who wanted the error type at the root of the library's errors found it exported from the package on the same day. The two additions shipped together in release 0.3.14 of the Anthropic Python SDK, anthropic-sdk-python.